Four endpoints in the Zoom Users table have no scope without a suffix, according to the Zoom plugin's granular OAuth scopes reference in the anthropics/knowledge-work-plugins repository. Only `:admin` and `:master` versions are listed, for instance `user:write:user:admin` and `user:write:user:master`, which belong to Create users. The remaining three are `user:write:feature` for Bulk update features for users, `user:read:summary` for Get user summary, and `user:read:list_users` for List users.